Hana writes key policies for her company's cloud accounts. A team is bringing its own encryption key to an Anthropic Workspace, and she asks how to limit the key to that Workspace's data, and whether the step differs by cloud.

The value she needs is `compartment_id`, a read-only attribute of the `anthropic_workspace` data source in the Anthropic Terraform provider. It identifies the Workspace's encryption compartment.

On AWS, when she configures an AWS KMS customer-managed encryption key (CMEK) that isn't bound to a user profile, she references `compartment_id` in the KMS key-policy condition. That reference scopes the key to the compartment. On GCP and Azure the step is unnecessary: Anthropic enforces the compartment binding automatically, so the value does not need to appear in the key configuration. The CMEK integration guide gives the required key configuration.